**Questions and answers: messaging, tracking and extending a volunteer program with Claude**

The answers describe Claude Academy's example, in which Claude builds a volunteer management system for a tutoring nonprofit.

*What does Claude provide for communicating with volunteers?*
It writes a library of 12 email and message templates that are ready to use. They cover welcome sequences, training reminders, monthly newsletters, check-in requests, appreciation messages, event invitations and emergency communications. Customization guidance and a suggested sending schedule accompany every template.

*In what format does the tracking system arrive?*
Claude delivers an Excel workbook whose five tabs are interconnected: Volunteer Directory, Hours Tracking, Training Tracker, Impact Dashboard and Reference Data.

*Where would staff look for hours or certifications?*
Monthly logs with auto-calculations sit in Hours Tracking, while Training Tracker shows certification status with conditional formatting. Summary metrics and charts are on the Impact Dashboard, and Reference Data holds the dropdown lists and lookup tables. Across the workbook there are formulas for automatic totals, visual status indicators and filtered views for reporting.

*Can Claude help evaluate the program?*
Yes. A follow-up prompt in the same conversation can request an evaluation system made up of quarterly volunteer satisfaction surveys, an annual program impact assessment, a retention metrics tracker and an improvement planning template.

*What about recruiting, or adding positions?*
Both are also follow-up prompts. One asks for a one-page overview flyer, social media post templates, a volunteer interest form and talking points for recruitment presentations. Another asks for descriptions of new positions in the same detailed format as the existing roles.